**Did I typo something? The API says my thinking type "is not supported for this model"**

*First week on this codebase. I pointed it at Claude Sonnet 5.6 and got a 400 starting with:*

```text
"thinking.type.between_tools" is not supported for this model.
```

Your spelling is fine. The code sends `thinking: {"type": "between_tools"}`, which is how thinking gets turned off on Claude Sonnet 5.5. Claude Sonnet 5.6 runs every request with adaptive thinking, so it rejects that setting with the 400 error you saw.

Code that ran with thinking off should move to adaptive thinking at `low` effort. Delete the `thinking` field, or change it to:

```json
"thinking": {"type": "adaptive"}
```

Set `low` explicitly, since the default effort on Claude Sonnet 5.6 is `medium`.